When a newly routed Claude model needs its own instructions partway through a conversation, rewriting `system` or `tools` would invalidate earlier thinking blocks under the Claude API's preserved-thinking prefix check. Leave both fields untouched and add the change at the end of the history, stating that the new instructions supersede the previous model's. Outside tool loops (where Claude Sonnet 5.5 may ignore it) and on models that accept it, the vehicle for this and other mid-conversation changes is an appended message with `role: "system"`.